**Magnification does not substitute for visual reasoning**

Restoring lost pixels and interpreting them are separate problems. A crop-and-magnify zoom tool solves the first, while calling an almost-touching crossing between two chart lines still takes a model's best visual reasoning. The Claude Cookbook zoom-tool recipe (November 22, 2025) showed this on its near-tie chart question: smaller models failed far more frequently despite having the tool, with a result of 1 in 10 for claude-sonnet-5. The example was tuned for the benchmark's strongest chart reader, claude-fable-5.